**Why does my code break when it treats an agent version's `model` as a string?**

*I read `model` from the List Agent Versions response expecting a plain model name. What is it really, and what does `execution_identity` look like?*

In the example response of List Agent Versions (Claude API, beta Managed Agents, `GET /v1/agents/{agent_id}/versions`), `model` is an object, and the model name lives in its `id`. Next to it are `effort`, itself an object, plus `inference_geo` and `speed`:

```json
"model": {
  "id": "claude-opus-5-5",
  "effort": {
    "type": "low"
  },
  "inference_geo": "inference_geo",
  "speed": "standard"
}
```

The `execution_identity` field is also an object. The example shows it as `{"type": "service_account"}`.